**`/memories/batch1_notes.md` in the Claude Cookbook's combined run**

`/memories/batch1_notes.md` was the file the research agent saved with the Claude API memory tool after reading its first batch of documents in the Claude Cookbook's all-three-primitives run (March 20, 2026). The session had opened with the agent viewing the `/memories` directory. Immediately after compaction, which replaced earlier turns with a short summary, the agent viewed `batch1_notes.md` again and pulled about 2,370 tokens of its own notes back into context. The memory tool keeps such files in storage outside the context window.